**How to describe your monitoring setup accurately under CMEK**

When an operations team on Claude Platform writes down how its monitoring data is encrypted, customer-managed encryption keys (CMEK) cover less of it than the team may expect. Work through these steps.

**1. Record logs under Anthropic's key.** The Activity Feed, audit logs, and telemetry network traffic such as OpenTelemetry are kept there so that you can maintain compliance even if your own key can't be used.

**2. Do the same for OpenTelemetry destination settings.** The destination's name, endpoint URLs, and request headers use Anthropic's key. Request header values are write-only, so API responses never return them.

**3. Apply the at-rest rule to short-lived data.** Anything that isn't at rest, or whose time to live (TTL) is shorter than 24 hours, uses Anthropic's key. Cache is an example.

**4. Check how Claude Code connects.** If it goes through an LLM gateway or proxy, meaning a custom `ANTHROPIC_BASE_URL`, CMEK does not apply to Claude Code's operational telemetry. You can turn that telemetry off with an environment variable:

```bash
export DISABLE_TELEMETRY=1
```

**5. Note what can and can't be disabled.** Features whose data sits under Anthropic's key stay available, and **Settings** lets you turn off some of them. Claude Console feedback is not among those. Ratings and comments that members choose to send with the **Feedback** option are encrypted with Anthropic's key, and no setting turns the option off.